**Opening a cookbook with the problem**

Problem-first framing, paired with learning objectives that are specific and actionable, is the preferred way to open a Claude cookbook notebook. An objective like "Understand the API" or "Learn about agents" is too vague. A list of SDK methods or tool capabilities is a feature dump. An opening such as "We will build a research agent using the Claude SDK..." leads with machinery. These three faults are the introduction anti-patterns flagged by the cookbook-audit skill in the anthropics/claude-cookbooks GitHub repository.